A one-line change at a fintech startup switched its list of cloud-run sessions to sort by last modification. The request rate stayed the same, yet 429s began appearing the same afternoon.

The change added `order_by=updated_at` to the remote session list request in Anthropic's Compliance API, and that order has a lower limit of its own. A request that passes the shared limit (600 requests per minute per parent organization) also counts against the lower one.

The `anthropic-ratelimit-requests-*` headers on these responses follow a rule covering those two limits: they describe the one that refused the request, or, when neither did, the one with fewer requests left. A small `anthropic-ratelimit-requests-remaining` value here may therefore refer to the order's limit and not the shared budget. The client should pace these list calls by those headers and wait the `retry-after` seconds after a 429.